**Can I talk to Claude Code instead of typing?**

Voice dictation is controlled by the `/voice` command, whose syntax is `/voice [hold|tap|off]`. Run it bare to toggle dictation, or add an argument to be specific: `hold` and `tap` enable dictation in that mode, and `off` is the third option that the command accepts.

```
/voice tap
```

One requirement applies: `/voice` needs a Claude.ai account. Check which account your session uses by running `/status`, which displays it on the Status tab of the Settings interface.